**Contents of the Google managed guide for Claude**

"Claude Models on Google Cloud (Google managed)" names both an offering and its guide, located at https://platform.claude.com/docs/en/build-with-claude/claude-models-on-google-cloud/google-managed. The guide shows how to install an SDK and how to make a first request. In this offering, Google operates Claude models as part of Google Cloud's Agent Platform, and requests go to Agent Platform prediction endpoints. The SDK is the Anthropic SDK for the developer's language, and its client name contains `Vertex` in every language (all lowercase in Go).